**Q: Least privilege question: can I cut an admin key down so it only reports costs for our Claude Console organization?**

A Console Admin API key can't be narrowed that way. It has no scopes to choose, so any program holding it can manage the whole Claude Console organization (`platform.claude.com`) where the key was created. A key you intend for cost reports can also call the Admin API for members, workspaces, and Developer API keys. A few things still need a token with the `org:admin` scope: service accounts, federation and, by default, sensitive actions such as inviting members.

You may be thinking of Claude Enterprise. An organization managed on `claude.ai` uses an Enterprise Admin API key, and that key reaches only what its scopes allow.